**Migration checklist: replacing hand-written Claude API code with the Anthropic Ruby SDK**

An application that called the Claude API through its own HTTP wrapper can retire several pieces of that wrapper after `bundle add anthropic` (Ruby 3.2.0 or higher).

**1. Move the global deadline into the client.** The SDK gives non-streaming requests 10 minutes by default. If the old wrapper allowed 20 seconds, state that once:

```ruby
anthropic = Anthropic::Client.new(timeout: 20)
```

Every request from this client now defaults to 20 seconds. Check any streaming code before merging, because this same setting ends a stream that runs past 20 seconds.

**2. Delete the page-fetching loop.** List methods in the Claude API return results in pages. Each list response in the SDK carries an iterator that requests further pages when they are needed:

```ruby
page = anthropic.messages.batches.list(limit: 20)
page.auto_paging_each do |batch|
  puts(batch.id)
end
```

**3. Stop reading large files just to upload them.** A `Pathname` avoids paging a big file into memory, and it sends the file name as well:

```ruby
require "pathname"

file_metadata = anthropic.files.upload(file: Pathname("/path/to/file"))
puts(file_metadata.id)
```

**4. Remove custom serializers and comparison helpers.** Parameter objects and response objects all descend from `Anthropic::Internal::Type::BaseModel`. That base class supplies `#to_h`, `#deep_to_h`, `#to_json` and `#to_yaml`, so `file_metadata.to_json` needs no extra code. Equality is structural: when two API calls return the same values, `==` between the responses is true. Instances pretty-print, and so do the classes themselves.